Setup for risk detection on a self-hosted Claude Managed Agents server has two parts: choose the agents to cover, then run your first check. Risk detection is the feature in which Claude reviews agent sessions each day and reports risky behavior. The recommended choice is to turn it on for all agents, because agents that you create later are then reviewed automatically.